Narrowing a list of Claude Managed Agents agents by creation time takes one or two optional strings in the public beta Anthropic Terraform provider. A lower bound keeps agents created at that time or later, while an upper bound keeps agents created at that time or earlier, and both include the boundary itself. On the `anthropic_beta_agents` data source, the lower bound is `created_at_gte` and the upper bound is `created_at_lte`.

```hcl
data "anthropic_beta_agents" "recent" {
  created_at_gte = var.since
}
```